"I switched that off," says an IT administrator at a logistics firm. He set `coworkTabEnabled` to `false` in Claude Desktop on third-party (3P), yet a dispatcher typed a question on the home screen and got a task. On an older warehouse laptop, the same action opened a plain conversation.

Both results are expected. Unified Claude is on by default in current versions of Claude Desktop, and tasks are on with it, even where `coworkTabEnabled` is `false`. With Unified Claude on, a message sent from the home screen starts a task. On some devices with an earlier version of Claude Desktop, the message starts a Chat conversation instead, which explains the warehouse laptop.

The difference matters for what Claude can do. A task has access to granted folders and a code-execution environment, while Chat offers a deliberately small set of tools for quick questions and drafting.